SEP-2575 (created 2025-06-18, Final), the proposal "Make MCP Stateless", applies statelessness to the STDIO (standard input/output) transport of the Model Context Protocol (MCP) as well as to HTTP. Its principle is that the transport should be only an implementation detail. If one version of a protocol supports functionality that does not map cleanly onto another version, the proposal regards them as really being two different protocols. The document records the design as accepted; later protocol changes are governed by the current MCP specification.